Five practical needs each have a notebook in the `misc` folder of anthropics/claude-cookbooks. Parsing PDFs and passing them to Claude as text is in `pdf_upload_summarization.ipynb`. Automating prompt evaluation with Claude is in `building_evals.ipynb`, and getting consistent JSON output is in `how_to_enable_json_mode.ipynb`. A content moderation filter for an application is the subject of `building_moderation_filter.ipynb`, while `prompt_caching.ipynb` covers efficient prompt caching. The Claude Cookbooks README lists them under Advanced Techniques.